Priya leads engineering at a logistics company where three teams call the Claude API: one builds a customer chatbot, one runs document extraction, and one experiments with prototypes. All three share the same pool of keys, and nobody can say which project a given key belongs to. She wants each effort kept apart without opening separate accounts.

Workspaces in the Claude Console fit this need. A Workspace is a collaborative space inside a Console organization where teams separate API resources by use case. Priya can set up one Workspace for the chatbot, one for extraction and one for prototypes, all within her existing organization.

There is a ceiling to plan around: each organization is limited to 100 Workspaces. Three is far below that, but a plan to give every one of 150 small experiments its own Workspace would not fit.